**Longer sentences and fewer paragraph breaks after a model change**

If output from a Claude API application starts arriving in longer sentences with paragraphs broken less often after a move from Claude Fable 5, the cause may be a known trait of the newer model. Stock phrases are uncommon in Claude Fable 5.1's text, and it rarely leaves jargon unexplained, yet it sometimes packs its prose more tightly than Claude Fable 5 does. This behavioral difference of Claude Fable 5.1 is referred to as writing density.